A stakeholder who is wrongly told that a contract's renewal has been logged will rely on a reminder that never fires, which is worse than receiving no reassurance at all. That reasoning shapes how a missing tracker entry is handled in Anthropic's claude-for-legal repository. If no `renewal-tracker` output exists for the contract, Claude either runs that skill before writing, or leaves the claim out and lists "Add to renewal tracker — not yet done." as an action item. Both paths are set out in the commercial-legal plugin's `stakeholder-summary` skill.